# Raw media in the Zoom Meeting SDK for Linux

Raw data is the audio and video that a meeting bot captures for itself. According to the `meeting-sdk/linux` skill in the partner-built Zoom plugin (anthropics/knowledge-work-plugins), the Linux SDK can capture sound as 32kHz PCM, in mixed or per-user form, and pictures as YUV420 frames laid out in contiguous planar format.

Access to this data is gated. The Zoom Video SDK, which the skill lists for Windows, macOS, iOS and Android, authenticates with a JWT alone and exposes raw data directly. The Meeting SDK (Linux) is listed as Linux only, needs an OBF or ZAK token in addition to the JWT for external meetings, and requires a call to `StartRawRecording()`.

In the skill's quick start, that call sits in the `onMeetingStatusChanged` callback and waits for the status `MEETING_STATUS_INMEETING`. The bot obtains a controller from `meeting_service->GetMeetingRecordingController()` and asks `CanStartRawRecording()`. Only a result of `SDKERR_SUCCESS` leads to `StartRawRecording()`, and the subscriptions come after it.

Audio and video are subscribed differently. Audio takes a helper and a delegate, an object that the bot supplies. Video takes a renderer, a resolution and a user ID.

```cpp
GetAudioRawdataHelper()->subscribe(new MyAudioDelegate());

IZoomSDKRenderer* video_renderer;
createRenderer(&video_renderer, new MyVideoDelegate());
video_renderer->setRawDataResolution(ZoomSDKResolution_720P);
video_renderer->subscribe(user_id, RAW_DATA_TYPE_VIDEO);
```

Raw audio also depends on the host. A headless machine still needs PulseAudio and its config file, `~/.config/zoomus.conf`. The skill launches it with `pulseaudio --start --exit-idle-time=-1` and then creates two virtual devices with `pactl load-module module-null-sink sink_name=virtual_speaker` and `pactl load-module module-null-sink sink_name=virtual_mic`.